**Administrator questions about oversight on Claude Platform**

*Can we block a prompt before Claude processes it?* Claude Enterprise organizations can do so with inference hooks, a beta that opened on August 5, 2026. Governed prompts from Claude Code, Cowork and claude.ai wait for an allow or deny verdict from the organization's AI security server before inference goes ahead. Hook requests are signed, failure handling is configurable, and all denials appear in the compliance Activity Feed.

*Where is the transcript of a Cowork session begun on a phone?* Cowork sessions started on claude.ai mobile or web belong to the Compliance API's remote endpoints. Find the session with `GET /v1/compliance/apps/sessions/remote`, then read it with `GET /v1/compliance/apps/sessions/remote/{session_id}/messages`.

*What about Claude Code running on an employee's laptop?* Cowork and Claude Code sessions on users' machines are local sessions. `GET /v1/compliance/apps/sessions/local` lists them organization-wide, `GET /v1/compliance/apps/sessions/local/{session_id}` gives one session's metadata, and `GET /v1/compliance/apps/sessions/local/{session_id}/messages` gives the transcript. Local and remote calls both take the existing Compliance Access Key with the `read:compliance_user_data` scope. Remote endpoints launched August 3, 2026, and local ones August 11, 2026, in beta for Claude Enterprise organizations; for Cowork and Claude Code sessions the beta ended August 26, 2026.

*Which workspace handled a given Claude API call?* The `anthropic-workspace-id` response header, added August 11, 2026, tells you. It holds the `wrkspc_`-prefixed ID that the API key or access token resolved to, even when that is the organization's default workspace.

*Can we choose where inference runs for a Claude Managed Agents agent?* Yes. For data residency, put `inference_geo` inside the `model` object when the agent is created, or override it for one session.